**I'm setting up my Zoom app for Conference Room Connector. Am I right that I have to look up scopes for each endpoint separately?**

Yes. Scopes, the permission names that an app needs for a call, are defined per operation in the Zoom Conference Room Connector API, and they frequently use granular names. The Zoom plugin's reference in Anthropic's knowledge-work-plugins repository, `crc.md`, therefore advises checking the Zoom API Hub page for each operation to find the exact scopes before implementation. Its own tables give method, endpoint, summary and operation ID but no scope names. If your app calls both `GET /crc/room_templates` and `POST /crc/room_templates`, check the API Hub page for each of the two operations.